**When team costs add up to more than the organization spent**

Team rows in the legacy Claude Enterprise Get Per-User Cost report can total more than the organization's figure. A person who belongs to two RBAC groups is counted in full under both, not split between them. People who belonged to no group on the UTC day in question fall into one unassigned row whose group value is null. Repeating the identical query with `group_by[]` removed gives the true total. This overlap, called any-membership semantics, applies when `/v1/organizations/analytics/user_cost_report` is grouped by `rbac_group_id`.